To debug a podcast show-notes generator, an engineer wants to see what kinds of events the Claude API sends during a response, with no convenience layer in between. The low-level option in the Anthropic Python SDK is to pass `stream=True` to `client.messages.create()`. The call then returns a raw event iterator that can be looped over directly:

```python
for event in client.messages.create(
    model="claude-opus-5-6",
    max_tokens=64000,
    messages=[{"role": "user", "content": "Write show notes for a gardening episode"}],
    stream=True,
):
    print(event.type)
```

Each pass prints the type of one event. This form does no final-message accumulation, so when the loop ends the SDK has not assembled the complete reply for you. If the engineer later needs the full message, the recommended `client.messages.stream(...)` helper provides it through `get_final_message()`.